The CA key, `ca.key`, lives in the deployment when you supply your own certificate authority (CA) to a Claude Enterprise MCP tunnel. On Kubernetes, anyone who can read the namespace's Secrets can read it. On Docker Compose, anyone who can read `data/` can do the same. For that reason, keep your company CA out of the deployment, and create a separate CA that serves this tunnel only when you replace the current one.